**Behavior-preserving fixes and their three exceptions**

Behavior-preserving fixes make up most of a preserved-thinking migration on the Claude API, which keeps replayed `thinking` blocks valid on models such as Claude Opus 5.5 by ending edits to already-sent content. They are safe by construction, since they change how the history is carried and leave what the model is told alone. Three changes fall outside this group and need the project's eval, test suite or outcome checks:

- replacing a compaction scheme
- choosing to drop thinking at a boundary
- changing what Claude is told or trusts

A safety fix never waits for that eval.